Step 3 of the plan-payroll skill in Anthropic's Small Business plugin stages the payroll run. Claude invokes the `payroll-prep` skill with the pay period, the roster and the cash verdict from Step 1. It returns a person-by-person run sheet, every anomaly flagged against the person it belongs to, totals, and the cash needed on the pay date. The forecast is carried forward, not recomputed: whether the run clears is judged from the chain's existing forecast plus anything the Step 2 invoice reminders are expected to collect.